**Q: Front-end dev here, and I'd love to skip writing a server. How bad is it if my site's JavaScript holds the Claude credential?**

Anyone who uses the page can read it. A credential in a webpage's code is visible to the page's users, so code running in their browsers is the wrong place to call the Claude API from. The typical layout has two hops: your web front end calls your own back end, and the back end, which holds the credential, calls the Claude API. When you write that back end, have it create a new request to the API. A browser request forwarded as it is keeps its `Origin` header, and the API treats it as a request from a browser.